Marco, an IT administrator at a publishing house, is writing an offboarding script for his Anthropic organization. He plans to use the Admin API key stored in his password vault for the step that takes a bot's identity out of a workspace.

That key won't work for this step. The Claude API endpoint Delete Service Account Workspace Member, `DELETE /v1/organizations/workspaces/{workspace_id}/service_accounts/{service_account_id}`, does not accept Admin API keys. It requires an OAuth access token carrying the `org:admin` scope.

Marco changes the script to send such a token in the `Authorization: Bearer` header. He can obtain it with `ant auth login --scope org:admin` or through a workload identity federation rule. The method and path of his request stay the same; only the credential changes.